A systems administrator at a university lab is drawing a diagram of the proxy her group runs for Claude's outbound requests. Some colleagues use Claude in Slack and others use claude.ai/code, and she has penciled in that Anthropic logs only the Slack side and clears it on the organization's retention schedule.

Both notes need correcting. For a self-hosted Agent Proxy, Anthropic keeps service logs of the proxy's calls, and these apply to claude.ai/code sessions as well as Claude Tag sessions, which are Claude's work in Slack. The logs carry details such as the time, status, user agent, the connecting network address, in some cases the destination, and organization, environment, session, and account IDs.

Anthropic can keep a copy of these logs in its analytics systems. Service logs don't follow the organization's data retention period.